`compliance_api_accessed` is the activity recorded by a request to the Compliance API Security posture endpoint, `GET /v1/compliance/organizations/{organization_id}/security_posture`. One such activity is recorded per request, for either of two key types: a key for the parent organization, or a key for a single organization on Claude Enterprise. The request must also pass the key, scope, and version checks and carry no query parameter.